Cleaning up an outdated input file after Claude Managed Agents work starts from the file's ID, since that is how the Claude Platform Files API addresses a single file. A developer who calls the API directly puts the ID in the path `/v1/files/{id}` and uses the HTTP method `DELETE`. A `GET` on that path would return the file's metadata instead. A developer who uses the TypeScript SDK passes the ID to `client.beta.files.delete(id)`.